**My Agent SDK app never shows messages from other agents while they arrive. What am I missing?**

I'm using TypeScript, and I only ever see a peer's `origin` on the final result.

That is what happens without one option. A peer message comes from an in-process teammate, a subagent, or another of your Claude Code sessions, and in the TypeScript Agent SDK you see its `origin` only on the result of a turn that the message started, unless you ask for replays. Set `extraArgs` like this:

```typescript
import { query } from "@anthropic-ai/claude-agent-sdk";

for await (const message of query({
  prompt: "Hello",
  options: { extraArgs: { "replay-user-messages": null } },
})) {
  console.log(message);
}
```

Peer messages then reach the stream as replayed user messages, each with `origin` and with its text in `message.content`.